`user.interrupt`, sent while an outcome is active in Claude Managed Agents (beta), yields a `span.outcome_evaluation_end` event with `result: "interrupted"`. An outcome is a task graded against a rubric, and the event is emitted even if the grader had not begun evaluating. In that case `outcome_evaluation_start_id` holds an empty string instead of an event ID, as in this excerpt:

```json
{
  "type": "span.outcome_evaluation_end",
  "outcome_evaluation_start_id": "",
  "result": "interrupted"
}
```

Check the field before using it as a lookup key. There is one exception: an interrupt sent while the session is paused at its session budget is accepted and ignored.